Ingrid's server launches Claude Code inside a container, while her application code runs on the host. She wants an idle process waiting in that container, and she has to work out which directory it will sit in.

She is using `prewarm()`, the alpha function in TypeScript Agent SDK v0.3.282 or later that starts a spare process ahead of any session. By default a spare waits in a private temporary directory under the Claude Code config directory. If `options.cwd` is set in the `prewarm()` call, it waits there.

The default is a problem for Ingrid. Her `spawnClaudeCodeProcess` option runs Claude Code in the container, but the temporary directory is created on her own machine. In that setup, or with any other machine, `prewarm()` needs an `options.cwd` that exists on the far side:

```typescript
const spare = await prewarm({ options: { ...containerOptions, cwd: "/workspace" } });
```

Here `containerOptions` holds her `spawnClaudeCodeProcess`.